An agent's call to the Claude API that used to succeed might have begun returning errors after December 15, 2026. Two things were worth checking: where the call came from, and whose credential it carried. The API had begun rejecting more calls from Claude Managed Agents cloud sandboxes whose network access was `limited`, including calls made with an API key or token belonging to another organization. Because the rollout was staged, the failure could reach one sandbox later than another.